**Seeing when Claude first entered a Slack channel**

Organizations on Enterprise plans can find out when Claude was first added to or used in a Slack channel. A record of that event, carrying Slack IDs, was introduced for Claude Tag with the Claude Code 2.1.340 release (December 8, 2026). The place where that record appears is the Compliance API.